**Estimating effort for a migration off `usage_report/messages` and `cost_report`. Which parts of our client can we leave alone?**

Seven things carry over from the legacy Usage and Cost API to the beta Usage and Cost Analytics API:

- your credential
- the `anthropic-version` header
- the parameter names `starting_at` and `ending_at`
- the `[]` suffix on array parameters, as in `group_by[]`
- the pagination field names
- the token and cost field names
- the usage endpoint's bucket widths: `1m`, `1h` and `1d`

Matching names don't mean matching structure. The width values now go in `time_bucket_width`, metrics sit under `usage` or `cost` in each row, and every request needs the added header `anthropic-beta: analytics-usage-cost-2026-08-24`.